**A shared helper that enables the beta on every request**

Some codebases enable Resumable Messages (beta) in one helper that all Claude Messages API calls pass through. An older `pause_turn` handler that only resends the assistant content then produces a continuation request with the beta on and no token, and the API can answer it with a 400 error. With Resumable Messages enabled, a paused server-tool turn is continued with one specific value that comes with the `pause_turn` response: its resumption token.